# Decision guide: where to go for a change in Claude for Government

A Claude for Government tenant has a tenant view, used by tenant administrators, and an org view for an organization inside the tenant. The right starting point depends on the task.

**You want to review or adjust what individual people can spend.** Each person's spend limits come from seat tiers. After setup, reach them by choosing **Switch to org view** in the footer of the page and then going to **People > Tiers**.

**You want to adjust an organization's spend cap.** That is a separate setting from seat tiers. Caps can be changed on the tenant Billing page.

**You are setting up a tenant with several organizations and cannot find Seat tiers or Products in the tenant setup wizard.** With more than one active organization, those two steps belong to the organization owners. Ask each owner to complete **Seat tiers** and **Products** in their own organization setup wizard.

**You plan to remove a routing rule.** Routing rules decide which organization a person lands in when signing in, and a new person who matches no rule cannot sign in. If the rule you remove is the tenant's only one, expect the **Resume setup** banner to return to the tenant admin pages. The tenant setup wizard checks the tenant's live state rather than its history, so the banner remains until the readiness checklist is satisfied once more.

**You see the Resume setup banner on a tenant that was already configured.** Treat it as a sign that something changed since setup. The banner's button opens the wizard, and each wizard step edits the same settings as the matching page in the full admin portal, so the fix can be made in either place.